# Runbook: making every plugin in an organization marketplace available by default

**Applies to:** Claude Enterprise organizations using the Plugins API with an Enterprise Admin API key and the Python SDK. Steps 1 and 2 need `read:plugins`, and step 3 needs `write:plugins`.

**1. List candidates.** `GET /v1/organizations/plugin_marketplaces` mixes organization marketplaces with members' personal ones, sorted by `created_at` descending. Pass `owner_type="organization"`, because setting a default on a personal marketplace fails with `403`. The SDK pages automatically.

**2. Record the current value.** `retrieve` returns one marketplace by ID.

**3. Write the new default.** `update` calls `POST /v1/organizations/plugin_marketplaces/{marketplace_id}` and returns the marketplace. It works for `manual` and synchronized marketplaces alike.

```python
client = anthropic.Anthropic()
api = client.organization.plugin_marketplaces

for m in api.list(owner_type="organization"):
    print(f"{m.id}: {m.name}")

marketplace_id = "marketplace_01Lp8uM5qS1yG6tV3aW4kQ7r"
before = api.retrieve(marketplace_id)
after = api.update(marketplace_id, default_installation_preference="available")
print(before.default_installation_preference, after.default_installation_preference)
```

`default_installation_preference` is required, and no other field can be updated.

**4. Check the effect.** An installation setting controls who can use a plugin. Each plugin in the marketplace that lacks an organization-wide setting of its own now reports `available` as its `organization_installation_preference`, and plugins added afterward do the same. Expect a single `marketplace_updated` event, no event per plugin, and no change to any plugin's `updated_at`.

**Re-running.** Sending the value that is already set changes nothing.

**Reverting.** Write the previous value; `null` is not allowed, since a marketplace keeps a default once it has one. If the marketplace had never been given a default, step 2 showed `not_available` although no setting was stored, and the first write to such a marketplace counts as a change even when the value written is `not_available`.